Privacy mode is a server-side filter that Telegram bots have on by default: from groups, only @mentions and replies are delivered to the bot's code. This matches the default `requireMention: true` in the Telegram plugin for Claude Code, so it is normally invisible. The plugin's `--no-mention` flag, which processes every group message, requires disabling it: message @BotFather, send `/setprivacy`, pick the bot and choose Disable. Without that step, Telegram never delivers the messages regardless of local config.